**Q: I assume that in Claude for Legal, a renewal cancel-by date landing on a Sunday is meant to be adjusted without the user having to ask about weekdays. Do I have that right?**

Yes. The contributing guide for anthropics/claude-for-legal uses exactly this case as an example. A cancel-by date that falls on a Sunday should not land correctly on the user's calendar only because the user thought to ask about weekdays. The guide says the register schema and the Mode 2 output should carry the business-day roll-back themselves.

The example illustrates the guide's design principle that the right behavior is written into the skill, so a correct result doesn't depend on something outside the skill's own instructions happening to supply it.